**Walkthrough: how a case file moves through EvenUp's AI Drafts**

AI Drafts is the Claude-supported drafting product of EvenUp, whose platform serves personal injury firms. A case often arrives as 1,000 pages or more. Anthropic's case study on EvenUp describes the following stages.

1. **Sort.** Each document is first classified by type, such as billing statement, clinical note or intake form, so the system asks each page only what it can answer.
2. **Read on a ladder.** Pages are read the most affordable way possible: real text, then standard OCR, then Claude's vision for scanned bills and checkbox forms that neither can handle. Vision costs the most, and it earns that cost because a misread number hurts the client. Either the demand asks for too little, or the adjuster catches the error and the firm's credibility goes with it.
3. **Settle the facts.** Every fact keeps a citation to its source page, duplicates are merged, and the record is settled once before drafting. Nothing downstream would catch two parts of the system disagreeing about one fact, and a single contradiction is enough for an adjuster to discount the entire demand.
4. **Set the blueprint.** Opus (the case study names Claude Opus 4.8 for the deepest reasoning) determines the applicable legal rules, the other side's likely attacks and the throughline, then checks consistency across the document once.
5. **Write.** Sonnet, whose version the case study does not state, writes each section under state-by-state rules written in plain English instead of code. Emre Yamangil, EvenUp's Principal Machine Learning Engineer, said, "That only works if the model obeys the fortieth instruction, buried deep in a long document, as faithfully as the first. Claude did."
6. **Sign.** An attorney reads, checks and signs every draft.